Amara is trimming her company's backup schedule. She has heard that replicas of the Claude apps gateway, the service developers sign in to from Claude Code, are stateless, so she marks its database as disposable. Her company caps how much each developer may spend on Claude.

The replicas are stateless because the gateway keeps its state in PostgreSQL. The `spend_limits` table holds the configured spend caps and pooled budgets, and the `spend` table holds each principal's period-to-date spend counters in cents. Losing the database loses both spend tracking and caps.

Any operator who uses spend limits on the gateway should back up its Postgres database regularly. Since Amara's company does use them, she keeps the gateway's database on the regular backup schedule.